**Decision guide: which Greenhouse plugin skill fits the question**

The Claude marketplace listing for the Greenhouse plugin shows these included skills: brand, candidate-debrief, candidate-status, configure, daily-brief and interview-week. Four of them answer everyday recruiting questions, and the choice among them depends on scope. A "req" below is a job requisition.

**When the question is about the whole desk today,** choose daily-brief. Drawing on Greenhouse applications and scorecards, it produces a recruiter's morning page with one status word per req, new and quiet candidates, decisions waiting, and scorecards begun but not yet submitted.

**When the question is about the schedule,** choose interview-week. It serves recruiters and coordinators, listing the next 7 days of interviews from Greenhouse by day and time. Panel membership is shown, along with the candidate, req, interview and status.

**When the question is where one person stands,** choose candidate-status. It finds the candidate across Greenhouse applications and returns req, status, stage k of n and days since activity. It separates scorecards that are in from those started but not submitted, and it gives what is next, whom to ask and the next interview.

**When the question is what to decide about one person,** choose candidate-debrief. It assembles an evidence brief from that candidate's Greenhouse scorecards. The user states the decision, and the skill records it as a note or stage move once the user confirms.

Unsubmitted scorecards appear in two places: daily-brief includes them in the morning overview, and candidate-status shows them for a single candidate.